Back from three days of leave, an engineering manager faces hundreds of unread messages and wants only the ones that need her.

Anthropic's Claude Cowork Product Guide marks the obvious prompt, "Find anything important in Slack," as less effective. Its illustrative effective version reads: "Check #eng-leads, #exec-staff, and any DMs from Priya or Marcus from the last 72 hours. Surface anything where I was @-mentioned, anything tagged urgent, and anything where a decision is pending on me. Ignore standups and bot posts."

That version names the channels and senders, sets a time window, says what to surface, and says what to skip, so Claude Cowork doesn't have to guess. The guide's research and synthesis example follows the same pattern. It replaces "Summarize what's happening with the pricing project" with a prompt naming a Drive folder and a Slack channel, asking what's settled and what's open, and skipping anything older than April 1.